**Honestly, I don't want to click through dashboards. Is there some way to just ask Claude who's using it the most at our company?**

Analytics chat in Claude Enterprise does this for admins. You type a usage question in plain language, and Claude returns charts that can be exported and shared with stakeholders. Anthropic's own examples are "Which teams doubled their Claude usage this month?" and "Where are we getting the most value per seat?" In its July 2, 2026 announcement, Anthropic said analytics chat could now answer a much broader set of questions and produce richer artifacts that admins can explore in more depth.